During a review, a retired engineer asks his advisor how the tax percentage on the page was arrived at. A lone percentage gives the advisor no way to show him the math.

The estate-and-tax-brief skill in Anthropic's Claude for Financial Advisors plugin is written to prevent that moment. In Step 3, the prior-year tax look-back, it tells Claude to report every effective rate together with the tax dollars and the income amount behind it, "never a bare percentage." The stated purpose is that the advisor can reproduce the arithmetic. When an effective rate from the household's look-back report appears in the brief, the tax dollars and the income amount behind it appear with it, so the advisor can check the figure and walk the client through it.